**Q: Give me the exact order for converting a customer marked under ZDR-only terms to EFS. Which step is the one I can't rush?**

Step 2. For a customer that you marked while you had only the zero data retention (ZDR) terms, the move to Enterprise Frontier Safeguards (EFS) goes like this:

1. Finish setting up your organization, EFS terms included.
2. Ask your Anthropic account team to confirm that this customer can be marked for EFS, and wait for the reply. The steps after it end the customer's ZDR.
3. Pause the customer's ZDR requests or move them to 30-day retention.
4. Remove the mark.
5. Mark the customer again.
6. Check their status, and hold off on moving their requests to a workspace with EFS on until Anthropic approves the user profile.